An engineer cofounding a property-management startup hasn't created her Anthropic API key yet, and she also has to track down a webhook for a connector. She assumes the build has to stop until both are in hand.

With Anthropic's launch-your-agent skill for Claude Code, it keeps going. The skill's Stage step does its work without the key: Claude validates the payloads, writes the resumable launch sequence and `LAUNCH.md`, and runs an `ant`/curl check. `LAUNCH.md` holds the exact create-calls for Claude Managed Agents in order.

Her part runs in parallel. The brief she approved after the interview already told her which credentials to grab and where, namely the API key and any connector token or webhook, so she fetches them while Claude stages. The key step comes after that staging work.